A researcher who has validated a vulnerability and wants to tell Anthropic is asked not to open a public issue. The requested channel is a submission form on HackerOne, the platform where Anthropic says its security program is managed. This request is written in the "Reporting security issues" part of SECURITY.md, the security policy of the anthropics/claude-code-playground repository on GitHub.